A travel-planning chat written in Python can have its history cached while every message remains a plain role-and-content dictionary:

```python
client = anthropic.Anthropic()

response = client.messages.create(
    model="claude-opus-5-6",
    max_tokens=1024,
    cache_control={"type": "ephemeral"},
    system="You are a helpful assistant that remembers our conversation.",
    messages=[
        {"role": "user", "content": "I am planning a week in Lisbon."},
        {"role": "assistant", "content": "Great choice. What would you like to plan first?"},
        {"role": "user", "content": "Which city did I mention?"},
    ],
)
print(response.usage.model_dump_json())
```

Printing `response.usage` as JSON displays usage for the call to Claude Opus 5.6. The one caching argument here turns on automatic caching in the Anthropic Python SDK, a mode offered on every platform except Amazon Bedrock (`bedrock-runtime`).